Pricing for Claude Sonnet 5 (`claude-sonnet-5`) was set at $2 / $10 USD per MTok (million tokens) at the June 30, 2026 launch. That rate was introductory at first and was made the standard price on August 10, 2026. The model also came with a new tokenizer, which turned the same text into approximately 30% more tokens. The 30% figure was approximate, because the exact increase depended on the content and the shape of the workload.